# Design note: call patterns for a report service on the Anthropic Java SDK

This service makes three kinds of Claude API calls through the Anthropic Java SDK, and each is handled differently.

**Short classification calls.** These are non-streaming and should give up quickly. Each one passes `RequestOptions` from `com.anthropic.core.RequestOptions` as a second argument, so the limit affects that request only. In the snippet, `params` is the call's `MessageCreateParams`:

```java
Message message = client
    .messages()
    .create(params, RequestOptions.builder()
        .timeout(Duration.ofSeconds(30))
        .build());
```

**Long report generation.** Reports need a large `maxTokens`, so they are streamed. Without streaming, a network that drops idle connections could make the request fail or time out with no response. The SDK's periodic keep-alive pings to the API lessen that problem, but streaming remains the advised route for longer-running work. A started stream fails once 5 minutes pass with no data. The report request raises this by passing `Timeout.builder().read(Duration.ofMinutes(15)).build()` as its `timeout`. `Duration.ZERO` would mean no limit, and the team preferred a finite one.

**Background batch listing.** The asynchronous client pages through message batches, and completion is observed with futures. `pageFuture` is the `CompletableFuture<BatchListPageAsync>` from `client.async().messages().batches().list()`:

```java
pageFuture.thenAccept(page -> page.autoPager()
    .subscribe(batch -> {
        IO.println(batch);
    })
    .onCompleteFuture()
    .whenComplete((unused, error) -> {
        if (error != null) {
            throw new RuntimeException(error);
        }
    }));
```

`error` is non-null on failure, and `IO.println` is JDK 25 syntax. The other available design passes `subscribe` an `AsyncStreamResponse.Handler<>` overriding `onNext(MessageBatch batch)` and `onComplete(Optional<Throwable> error)`.